**An employee's laptop was stolen. Can I kick them out of Claude Enterprise sessions by API without deleting their account?**

Yes. The Admin API can sign a member out everywhere while leaving them in the organization (this capability is in beta). First sign them out of your identity provider or disable them there. Then find the member by email, shown here in the Python SDK:

```python
client = anthropic.Anthropic()

users = client.organization.users.list(email="jane@example.com")

for user in users:
    print(f"{user.id}: {user.email} ({user.role})")
```

Email matching accepts variants of an address, so confirm that the result is the person you mean. Then call `POST /v1/organizations/users/{user_id}/sign_out` with their `id`.

The key needs both `write:members` and `read:members`. Create it ahead of time so that it already exists when a device goes missing.